**`client.Beta.Tunnels`: New, Get and List in the Anthropic Go SDK**

The beta `client.Beta.Tunnels` service creates and reads tunnels. `New` calls POST /v1/tunnels with `anthropic.BetaTunnelNewParams`. `Get` calls GET /v1/tunnels/{tunnel_id} with a `tunnelID` string and `anthropic.BetaTunnelGetParams`. `List` calls GET /v1/tunnels with `anthropic.BetaTunnelListParams`. The first two return `*anthropic.BetaTunnel`, while `List` returns `*pagination.PageCursor[anthropic.BetaTunnel]`. All three return an error as their second value.

```go
var newParams anthropic.BetaTunnelNewParams
tunnel, err := client.Beta.Tunnels.New(ctx, newParams)

var query anthropic.BetaTunnelGetParams
tunnel, err = client.Beta.Tunnels.Get(ctx, tunnelID, query)

var listParams anthropic.BetaTunnelListParams
page, err := client.Beta.Tunnels.List(ctx, listParams)
```